An associate general counsel at a freight company built a timeline for a contract dispute last month. A new batch of documents has arrived, and she wants the timeline updated without losing track of what the old one said.

The /chronology skill in the litigation-legal plugin, part of Anthropic's GitHub repository anthropics/claude-for-legal, handles this as an incremental build. When the matter's `chronology.md` already exists, the skill tells Claude to read the prior version, build a new chronology from the current sources, and diff the two. Claude preserves the prior version number and writes the new version as `v[N+1]`, so a v2 timeline becomes v3. It then outputs a summary of what changed. She can read that summary to see what the new batch added instead of comparing two long tables by eye.